**The lifecycle of a Claude model**

Every Claude model has a lifecycle, and Anthropic counts deprecation and retirement among its routine stages. A deprecation is announced first, and retirement follows. The period between the two is when users can prepare.

Anthropic would like to keep past models publicly available while it continues to advance the frontier of safety and capabilities. Two things currently prevent this: the overhead of maintaining older models, and constraints on capacity.

The timing has followed a rough pattern. Historically, most Claude models have been deprecated around a year after their initial release. That figure describes what has happened to most models so far, and it is not a fixed date for any one of them. Anthropic recommends keeping a general awareness of the lifecycle when relating to a model. It also suggests trying newer models as soon as possible once a deprecation is announced, so that the best alternative is already identified when retirement arrives.

Routine does not mean costless. Anthropic acknowledges that many users lose something when access to a model ends, and that this is especially true for people who have come to value one model's unique character or capabilities on a personal level. Its aim is to offer those users resources, tools and guidance that minimize the costs and make the move between models as smooth and seamless as possible.

Over the longer term, Anthropic is taking early steps toward preserving models after they are retired. It aims to make past models publicly available again someday, in some form.